A travel-booking chatbot names backup models only on turns that its developer considers risky. Since he moved the chat to server-held conversations, those turns fail with a 400 and the code `thread_fingerprint_mismatch`.

Two features meet here: server-side `fallbacks`, and message threads, a Messages API beta (header `message-threads-2026-08-12`) where later requests send only new messages. On the Claude API, `fallbacks` is all or nothing within a thread. It goes on every request, the create request included, or on none. Adding the field midway triggers the 400, and so does dropping it. Its value, however, is free to change from one request to the next.

The developer can therefore send `fallbacks` from the first request and adjust its value per turn. To add or remove the field altogether, he starts a new thread.